**How modernize-assess handles credentials it discovers**

The `modernize-assess` command of the code-modernization plugin for Claude Code scans a legacy system for hardcoded secrets, among other weaknesses. Its output, `ASSESSMENT.md`, gets shared and committed, so discovered credential values never appear in it. When credentials turn up, the command gives Claude this procedure (`$system` is the name of the system being assessed).

1. **Set up the ignore file.** Create or append to `analysis/.gitignore` so that it contains both entries:

```
SECRETS.local.md
*.local.patch
```

2. **Verify in a git repo.** Before writing any finding, confirm that git ignores the inventory file:

```
git check-ignore -q analysis/$system/SECRETS.local.md
```

3. **Handle the case with no git repo.** Check for `.svn`, `.hg` and `CVS` as well, since a `.gitignore` protects nothing under another version control system. Without git, refuse the `--show-secrets` flag, write `SECRETS.local.md` to `~/.modernize/$system/`, and tell the user where the file went and why.

4. **Write the inventory.** Each credential gets a masked preview, its `file:line`, its type, what it grants, a guess at whether it is production or test, and rotation advice. A column of raw values is added only when `--show-secrets` was given, and only in `SECRETS.local.md`.

5. **Mask the whole assessment.** Masking covers every section of `ASSESSMENT.md`, whichever agent produced the finding. Technical Debt needs it too, because that section quotes hardcoded config. Security Findings refers readers to the inventory with the line "Credential inventory in SECRETS.local.md (gitignored; not for sharing)".